A research programmer pulls observations from a FHIR test server and then fetches each linked patient one by one. His colleague has the opposite job: she searches patients and wants the observations that point to them. Both would like the related records in the same search.

The pagination reference of the fhir-developer skill in Anthropic's Claude for Healthcare plugin lists a search modifier, a query parameter that changes what a search returns, for each direction. `_include` includes referenced resources, which suits the programmer, whose observations reference patients:

```
_include=Observation:patient
```

`_revinclude` includes resources that reference the searched resource, which suits his colleague's patient search:

```
_revinclude=Observation:patient
```

The value `Observation:patient` is the same in both examples; the modifier decides which direction the reference is followed.